**Q: How do I list only dreams in a particular state, such as pending ones? What if I want two states?**

Use the `statuses[]` query parameter on the Claude API's beta List Dreams endpoint, `GET /v1/dreams`. It takes `BetaDreamStatus` values, and the response contains only dreams whose status matches one of them. To match more than one status, repeat the parameter, once per status. With no `statuses[]` parameter, the endpoint returns dreams of every status. This request asks for pending dreams:

```bash
curl -G https://api.anthropic.com/v1/dreams \
    --data-urlencode "statuses[]=pending" \
    -H 'anthropic-version: 2026-10-21' \
    -H 'anthropic-beta: dreaming-2026-04-21' \
    -H "Authorization: Bearer $ANTHROPIC_API_KEY"
```